The zero data retention (ZDR) status of mid-conversation system messages is Eligible, with restrictions that apply to Covered Models, a designation used in Anthropic's data handling terms. A mid-conversation system message is a `role: "system"` entry that a developer appends to `messages` in the Claude Messages API to add an instruction partway through a conversation on a supported model. The eligibility is qualified, so a statement that the feature is ZDR eligible is complete only with the Covered Models restrictions included.